**Working with the RBAC group default for Claude Code managed settings**

The default for RBAC (role-based access control) groups in Claude Code managed settings has its own path, /v1/organizations/claude_code/managed_settings/rbac_group_default, which contains no group ID. GET reads the default and POST changes it, and each gives a `BetaClaudeCodeRBACGroupDefaultManagedSettings`. In the Anthropic Python SDK the matching beta methods are `retrieve()` and `update(**params)` on `rbac_group_default`, a resource separate from the per-group `rbac_groups`.

```python
default = client.beta.organization.claude_code.managed_settings.rbac_group_default
current = default.retrieve()
changed = default.update(**params)
```